A developer who wants a smaller bill from Claude Fable 5 has two measured options, depending on whether any accuracy can be spared. If none can, Anthropic's runs showed the default's accuracy at roughly 70% to 87% of its cost with the effort setting at `medium`. If 1 to 3 points is an acceptable loss, cost per task fell by a third to a half at `low`. Both results come from GDPval, BrowseComp, WideSearch and DeepWideSearch, and other workloads on Claude Platform should be tested directly.